**Where the result of a Safety Case response shows up**

*Q: I'm new to Enterprise Frontier Safeguards. After we submit our findings as a file, where do I look to see that something happened?*

Look at the original Safety Case file. In this beta feature, each Safety Case (a request from Anthropic to investigate a set of messages) is a JSON file under `review-cases/` in your Case bucket. Once Anthropic reads a valid response file from `review-responses/`, it rewrites the Safety Case file so that `status.type` is `closed`.

Fetch the file again instead of relying on a copy you downloaded earlier, because that copy won't reflect the rewrite. Anthropic checks for responses on a schedule, so allow a day. After the case closes, `status.reason` in the same file is the next field to read.